Teams on AWS or Google Cloud that want agents running in managed cloud sandboxes do not have to leave their provider. AWS customers can use either Amazon Bedrock or Claude Platform on AWS, and Google Cloud customers can use Claude Models on Google Cloud (Anthropic managed). Each of these, along with the first-party Claude API, offers Claude Managed Agents, which is driven by the beta Agents, Sessions, and Environments APIs.